**Q: What do teams most often leave out of a commerce agent eval suite?**

Missing negative cases are the most common gap that the authors of Anthropic's "A guide to the anatomy of effective commerce agents" (September 2026) say they find in a suite. The guide holds that effective evaluation tests both desired and undesired behaviors, so every positive case should get a negative counterpart. Its examples are a "should serve" case for every "should refuse" case, and a "should just do it" case for every "should ask" case. In practice, a suite that checks whether the agent asks a clarifying question should also check that it acts without asking when no question is needed.